Each morning the owner of a wine shop asks the same thing: how many of last night's tasting notes did Claude actually produce? The Java developer answers by reading through every result and incrementing a counter.

The Message Batches API already reports that number. In the Java SDK, the `MessageBatch` object describing the batch exposes it through `batch.requestCounts().succeeded()`, with no need to open the results. Retrieve the batch until it has ended, then read the count:

```java
while (!batch.processingStatus().equals(MessageBatch.ProcessingStatus.ENDED)) {
    Thread.sleep(60_000);
    batch = client.messages().batches().retrieve(batch.id());
}
System.out.println("Tasting notes ready: " + batch.requestCounts().succeeded());
```

If the figure is lower than the number of wines submitted, some requests errored, were canceled or expired. Finding out which ones still takes the per-request results, matched by `customId()`.